Kenji administers software for an architecture firm. His partners want everyone to be able to let Claude search their email, calendars and documents as well as the web, and Kenji is the person who has to switch this on for the whole office.

Anthropic's on-demand Claude for Work webinar on Research and the Google Workspace integration has material aimed at his role. Its listed topics include implementation guidance for administrators who enable these features across their organization. The features are Research, which conducts multiple searches across connected internal data and the web, and the Google Workspace integration, which gives Claude access to Google mail, calendar and documents. The full title to look for is "Claude for Work: Unlocking the power of Claude with research and the Google Workspace integration." Attendees also get guidance on using these tools within their organization.